For Claude to change course after a tool breaks, it has to learn that the call failed and why. Take a `get_weather` tool that cannot match the location it was given: the application should return a tool result whose error message explains the problem. Typically Claude then acknowledges the failure and asks for clarification or attempts another approach. The Claude API marks such a result with this field:

```json
"is_error": true
```